The owner of a small brewery muses to her back-office assistant, "I wonder why the distributor's totals never match ours." It explains the mismatch, then presents an email to the distributor that she never requested.

Claude Fable 5 can occasionally take unrequested actions, such as drafting an email when none was asked for or creating defensive git-branch backups. The remedy for the assistant's developer is to define explicit constraints on what the model should and should not do:

```text
When the user is describing a problem, asking a question, or thinking out loud rather than requesting a change, the deliverable is your assessment. Report your findings and stop. Don't apply a fix until they ask for one.
```

Under this boundary, the owner's musing calls for an account of the mismatch and nothing further. The email waits until she asks for one.